Claude Cowork takes on whole tasks across a user's files and connected tools and delivers finished work. It reads from the user's folders and from the services the user has connected, carries out the work over many steps, and saves the result in a place where the user can open it. Turning a folder of research into a one-page brief is one example of such a task.